**I'm new to this. What is a telemetry destination in the Claude API, and if two of them cover the same workspace, which one wins?**

Neither has to win, because both receive the data. A workspace's spans go to every enabled destination that covers that workspace.

A telemetry destination is an OpenTelemetry destination, the place where the Claude API delivers exported spans. It belongs to an organization and is made of four things: an OTLP/HTTP endpoint, the request headers sent with every delivery to that endpoint, a setting for what the exported spans contain, and the set of workspaces it covers. You register one with `POST /v1/organizations/telemetry_destinations`. If one enabled destination covers all workspaces and another enabled destination lists only your production workspace, production spans reach both.